**Q: I love starting Claude Code at my desk and picking it up on my phone later. The session itself is local, so will that survive once our Claude Enterprise org applies the HIPAA configuration?**

It won't. That feature is Claude Code Remote Control, which continues a local session from a phone or browser, and it isn't available while the HIPAA configuration is applied. The configuration is the setting that brings local Claude Code and Cowork sessions under your Business Associate Agreement (BAA).

Three related features are also unavailable. Computer access lets sessions and scheduled tasks that run in the cloud use a linked computer's files, apps and browser. Dispatch is the Cowork agent that runs tasks in the background. Session sharing links are the third. All four are off, and no setting turns them on.